**Splitting tools into always-on and deferred sets**

To send only a few essential tool schemas up front on the Claude API, choose the names that should always be visible and copy every other definition with `"defer_loading": True` added. Claude needs a way to load the deferred ones, so the list also gets a tool search entry, whose type is `tool_search_tool_regex_20251119`. The Python code below assumes `TOOLS` holds your tool definitions; the resulting list goes in the `tools` parameter of `client.messages.create`.

```python
always_on = {"get_claim", "approve_claim", "deny_claim"}
tools = [{"type": "tool_search_tool_regex_20251119", "name": "tool_search_tool_regex"}]
for t in TOOLS:
    tools.append(t if t["name"] in always_on else {**t, "defer_loading": True})
```